**GKE 1.36.3-gke.1767000 and Managed Agents sandboxes**

GKE 1.36.3-gke.1767000 is the version from which a cluster serves both the `v1alpha1` and `v1beta1` Agent Sandbox APIs. Google warns that sandboxes not yet moved to `v1beta1` can stop working after an upgrade to this version or a later one. Operators of self-hosted Claude Managed Agents sandboxes (the `cma-sandboxes` Helm chart) should make that upgrade themselves, at a time when few sessions are running, and start the migration to `v1beta1` as soon as this command lists both versions:

```sh
kubectl api-versions | grep agents.x-k8s.io
```